# Pairing session: no backup, and `data/` is gone

Two engineers maintain a Claude Enterprise MCP tunnel on Docker Compose. The first host has lost all of `data/`, and they have no current backup. (For a research preview tunnel, this rebuild applies only on release 3.0.0 or later.)

**Priya:** Start with the directory. Run this in the deployment directory:

```bash
sudo install -d -m 0700 -o 65532 -g 65532 data
```

**Tom:** Done. Do I bring the stack up?

**Priya:** Not yet. Store the connect token again, but leave the stack stopped. The certificates go back next.

**Tom:** Which way?

**Priya:** It depends on where they came from. Our own certificate authority, or CA, would be copied onto the first host. Our own server certificate would be copied onto any host. Ours is a CA that setup created, so we run setup with a new token, here on the first host.

**Tom:** I thought we avoided running setup.

**Priya:** We run setup, or revoke a CA, only when a step or fix calls for it. This step does.

**Tom:** What if the loss were on an added host?

**Priya:** Unless we used our own server certificate, we'd copy the certificate from the first host instead.

**Tom:** And once setup passes?

**Priya:** We create both containers again, unless switching to a CA that setup added has already done that. After a copy, the step is the same.

**Tom:** I had to store a new connect token.

**Priya:** Then an Owner revokes the old one. Owner means the Owner or Primary Owner role, and that person opens the tunnel's page from **Organization settings > Tunnels** in claude.ai, at https://claude.ai/admin-settings/tunnels.